**Quick sanity check after a first apply of Anthropic resources?** *It finished without errors. What do I run to confirm it settled?*

Plan a second time:

```bash
terraform plan
```

Following a `terraform apply` with the Anthropic Terraform provider (in beta), this repeat plan should print `No changes`. If you edited the configuration in between, proposed changes that match your edits are expected. Changes that you didn't make are a different matter and count as a bug. Report them in the issues of the `anthropics/terraform-provider-anthropic` repository on GitHub, at https://github.com/anthropics/terraform-provider-anthropic/issues.